Marcus, a technical writer, uses Claude Code on the web to update documentation. He wants to see which project instruction files his cloud session actually picked up. He also tried to copy a very long conversation and found that some messages were missing.

Version 2.1.348 added something for each problem to Claude Code on the web. The `/memory` command came to some cloud sessions, where it shows the `CLAUDE.md` files that the session loaded. Marcus types `/memory` to see them.

A Copy conversation button came to some cloud and Remote Control sessions. It is offered when copying a long conversation misses some messages, which is what happened to him.

Both additions reached only some sessions, so Marcus may not find them in every one he opens.